The server behind Claude's PubMed connector enforces rate limits, which exist so that it complies with NCBI guidelines. If a rate limit message appears while Claude is searching or retrieving biomedical articles through the connector, the recommended response is to wait briefly and then try the request again.